**To keep requests small, can I prune older paused responses once a server tool turn has paused three or four times?**

No, keep them all. When the Claude API pauses a long-running server tool turn with `pause_turn` and you continue it, the reply contains only newly produced content. Nothing from the earlier paused responses is repeated, so the latest one cannot stand in for the others.

After three pauses, `messages` should hold the original user message and then the first, second and third paused responses in the order they arrived. In Python, append each one:

```python
messages.append({"role": "assistant", "content": response.content})
```

A request that omits an earlier paused response loses the work it contained, and it can also return a 400 error.